A charity's donation platform has a coding agent whose loop blocks for minutes whenever tests run. The volunteer maintainer wants to hand control back to Claude as soon as the job is queued.

That is what async tools on the Claude Messages API provide: an immediate answer now and the outcome later. In the documented example with `claude-opus-5-6`, Claude makes this call to a custom tool:

```json
{ "type": "tool_use", "id": "toolu_01", "name": "run_tests", "input": { "package": "api" } }
```

The application replies right away, in the next `user` message:

```json
{ "type": "tool_result", "tool_use_id": "toolu_01", "content": "Started job 12. The tests are still running.", "status": "running" }
```

The `status` field keeps the call open for a second result. The wait tool must be declared in `tools`, and the maintainer writes the loop by hand, because the SDK's tool runner doesn't support async tools.